Finding out what people said in a call, which decisions came out of it and what work was handed to whom is the purpose of one Claude marketplace plugin. It covers conversations captured by Vibe Bot, Vibe Dot or the Vibe AI app, and both meetings and calls are included. That plugin is Vibe AI, which pulls this record into Claude.